Anything an agent leaves in `/mnt/session/outputs/` during a Claude Managed Agents session (beta), such as a generated CSV, can be located afterwards from C# by asking the Files API for that session's files only. The request carries two values. One is the beta name `managed-agents-2026-04-01`, passed in `Betas`. The other is the session's ID, passed in `ScopeID`, which needs the `Betas` value next to it.

```csharp
var sessionFiles = await client.Beta.Files.List(
    new() { ScopeID = session.ID, Betas = ["managed-agents-2026-04-01"] });
```